The Skill sharing toggle is an organization setting in Claude whose default depends on the plan and configuration. It is on by default for Team plans and for Enterprise plans that haven't set a skills preference. Organizations with HIPAA readiness or other regulated configurations are the exception: skills and skill sharing both start off, and an admin can enable them. Two related toggles, "Share with organization" and "Share with groups," are off by default as well.